A remote session transcript from the Claude Compliance API contains the connector, web and other tool calls that a subagent made in a cloud session. Two caveats apply. The transcript does not mark these calls as a subagent's, and calls inside a skill or another subagent that the subagent runs are not always returned. The Claude Enterprise chat itself holds less: the delegation from Claude, its result, and the files and artifacts the subagent creates or sends.